For a Go agent that renames and sorts drone survey photos, a developer once filled in a tiny settings struct whose sole content was its own label. The label's enum is gone after the upgrade, and nothing appears to be left to fill in.

Claude's Go SDK v2, for API version `2026-10-21`, made required one-value `Type` fields constants, and it offers two ways to create a struct that had no other field. One is a new constructor, such as this one for the beta Managed Agents always-allow policy:

```go
anthropic.NewBetaManagedAgentsAlwaysAllowPolicyParam()
```

The other applies when the struct is a member of a union, a type in which one `Of...` field selects the variant. There, a pointer to the empty struct does the job:

```go
OfAlwaysAllow: &anthropic.BetaManagedAgentsAlwaysAllowPolicyParam{}
```